**Q: I'm building a warehouse table for Claude cost rows and want a column per dimension. Which keys can I expect under `group`?**

The `group` object carries a row's dimension values. In the example response for the beta Get Cost By Dimension endpoint (`GET /v1/organizations/analytics/cost`), it has 24 keys: `actor`, `actor_type`, `agent_id`, `api_key_id`, `claude_project_id`, `claude_tag_category`, `claude_tag_user_id`, `context_window`, `cost_type`, `deployment_id`, `environment_id`, `inference_geo`, `model`, `organization_id`, `product`, `rbac_group_id`, `service_tier`, `session_id`, `slack_channel_id`, `speed`, `tags`, `token_type`, `user_profile_id`, and `workspace_id`. The example fills in every key, but plan for nulls: fields such as `model`, `product` and `workspace_id` are populated only when that dimension is in `group_by[]`. Note that `actor` and `tags` are nested objects in the example, unlike the other values, which are strings.